`case "ask"` is the branch of a Claude Managed Agents TypeScript loop (beta namespace) for an `agent.custom_tool_use` event that needs approval. It awaits your `approvedByUser` function and always sends a `user.tool_confirmation`. Your `callTool` function and the second `events.send` run only inside `if (approved)`.

```typescript
case "ask": {
  const approved = await approvedByUser(event.name, event.input);
  await client.beta.sessions.events.send(session.id, {
    events: [{
      type: "user.tool_confirmation",
      tool_use_id: event.id,
      result: approved ? "allow" : "deny"
    }]
  });
  if (approved) {
    await client.beta.sessions.events.send(session.id, {
      events: [{
        type: "user.custom_tool_result",
        custom_tool_use_id: event.id,
        content: [{ type: "text", text: await callTool(event.name, event.input) }]
      }]
    });
  }
  break;
}
```

The value comes from the event's `evaluated_permission` field.